A payments service drops connections intermittently, and Amara, the on-call backend engineer, has three theories: a timeout, a connection pool leak or a bad retry loop. Checking them one after another in Claude Code is eating her day.

An agent team fits here. In this experimental Claude Code feature, enabled with `CLAUDE_CODE_EXPERIMENTAL_AGENT_TEAMS=1`, a lead session coordinates teammates that work in parallel. Debugging with competing hypotheses is one of its strongest uses, because teammates test different theories at once and converge on the answer faster. Amara can ask for one teammate per theory.

Teams are most effective wherever parallel exploration adds real value. The other strong cases are research and review, where teammates study different aspects and then share and challenge findings; new modules or features, where each owns a separate piece; and cross-layer changes spanning frontend, backend and tests. Teams use significantly more tokens than one session.